An engineering director tells Mei, who administers developer tooling, that Claude Code sessions should run on Opus or Sonnet models and nothing else. Asking people to choose carefully hasn't worked, and many simply leave the model on Default. Managed settings have a pair of keys for restricting which models sessions can use:

```json
{
  "availableModels": ["opus", "sonnet"],
  "enforceAvailableModels": true
}
```

`availableModels` is the list of permitted models; these two entries allow only Opus and Sonnet models. `enforceAvailableModels` covers the case Mei worried about: when it is `true`, the Default option obeys the list too. She adds both keys at the top level of `managed-settings.json`, or sends the same JSON through MDM or server-managed settings. The values shown are an example to adapt to her organization's own requirements.